**Cleanup ticket says "revoke vendor IAM once the last object is written." Does that rule work for our Enterprise Frontier Safeguards bucket on Google Cloud?**

No, the last write is too early. With customer-owned storage in Enterprise Frontier Safeguards (EFS, in beta), a workspace's Sealed Safety Data sits in a bucket in your own cloud account, and Anthropic has two jobs left there after writing ends: reading what is stored and deleting what has expired. Both need its access.

Rewrite the ticket so the trigger is a confirmation. Talk to your Anthropic account team, wait for their answer, and remove Anthropic's grants only once they confirm that Anthropic has stopped using the bucket. Disabling the bucket's key is no substitute for removing the grants, since the accounts can still list and delete.